**Questions and answers: what the AI does inside Medkit, Wrench Board and Maieutic**

These three tools took the top places in Anthropic's Built with Opus 4.7 hackathon, and each gives its AI a different job.

*In which tool does the AI grade the user?*
In Medkit, a simulated clinic for doctors in training. Students take a history, order labs, read imaging, diagnose and prescribe treatment. An agentic grader then assesses the whole encounter against the published clinical guidelines that a board examiner would also use.

*In which tool does the AI do the diagnosing?*
In Wrench Board, for electronics repair. Given a schematic, a boardview and a description of the symptoms, the agent builds a unified electrical graph and reasons over it. It indicates the exact pad to probe, reads measurements and revises its hypotheses until it has diagnosed the issue.

*In which tool does the AI hold back answers?*
In Maieutic, a coding environment for students. Claude asks clarifying questions about the student's plain-language spec and leaves the editor locked until a competent programmer could implement it without guessing. Autocomplete is off while the student writes Python. The chat panel answers reference questions directly, but it replies to reasoning questions with counter-questions instead of fixes.

*Does Maieutic check the finished code?*
Yes, through its core feature, the Intent-Diff Review. Claude sets the final code against the spec, labels each divergence as drift, revision or bug, and asks a neutral, non-accusatory question so that the student explains the issue.

*What does a Maieutic instructor see?*
A live dashboard lists one row per student with a cognitive summary of one sentence, and a click opens that student's interactions with Claude. Claude also examines the full cohort for misunderstandings shared across the class.